# Decision guide: which Anthropic Ruby SDK version does an Admin API tool need?

A Ruby tool that administers an organization through Anthropic's API can call only what its installed anthropic-sdk-ruby version supports. List the tool's jobs, find the release that added each one, and take the highest number as the minimum version.

- **Claude Code managed settings through the Admin API:** 2.11.0 (2026-11-19) added them, together with the `sandbox_egress_restricted` error on Admin API plugin methods.
- **External Storage:** 2.13.0 (2026-11-23) added it to the Admin API beta, so it arrived as a beta feature. Webhook events for external storage failure and recovery shipped with it.
- **Google-managed data controls:** 2.14.0 (2026-11-24) added them for Google Cloud projects and for user profiles.
- **Compliance review cases, notices and items:** support for these also arrived in 2.14.0.
- **Connectors, Connector Requests and Connector Request Blocks:** these joined the Admin API in 2.19.0 (2026-12-09).
- **The IP allowlist:** 2.19.0 added support for reading it and for replacing it.
- **Claude Tag Bundle repositories and plugins endpoints:** these came in 2.19.0 too.
- **Project tags in the Admin API:** 2.20.0 (2026-12-10) added support for them.
- **Usage and cost reports by Project:** 2.20.0 added filtering and grouping by claude.ai Project and by Project tag.

For example, a script that handles only Claude Code managed settings needs 2.11.0. Once it also replaces the IP allowlist, the minimum rises to 2.19.0, and grouping cost reports by Project tag raises it to 2.20.0.